**Server-managed settings and the Claude Code CLI**

Server-managed settings for the Claude Code CLI don't apply when Claude Code runs on a cloud provider. An admin moving an organization from Claude Enterprise to a third-party provider, such as Amazon Bedrock, Google Cloud's Agent Platform, or Microsoft Foundry, needs another channel for CLI policy. Three are available: a file, a macOS profile, or the Windows registry.